**Troubleshooting: a Claude Managed Agents agent shows no sign of using its memory store**

A memory store holds text files that persist between sessions (public beta as of April 24, 2026; the API may change). Work through these checks in the Python SDK.

**Is the setup current?** Memory store methods such as `client.beta.memory_stores.create` need a recent SDK release. The Claude Cookbook guide of that date installed `anthropic>=0.91.0`; upgrade with `pip install -U anthropic`, or add the package with `uv add anthropic`. The guide also calls for Python 3.11 or later and an `ANTHROPIC_API_KEY` whose key has access to the Claude Managed Agents beta.

**Does the agent have file tools?** Claude uses its standard file tools on memory, and those come with the built-in agent toolset. Confirm that the agent was created with:

```python
tools=[
    {
        "type": "agent_toolset_20260401",
        "default_config": {
            "enabled": True,
            "permission_policy": {"type": "always_allow"},
        },
    }
]
```

**Is the store attached to this session?** The directory `/mnt/memory/{store-name}` appears in the agent's environment when the store is attached. Look for an entry in the `resources` array of `client.beta.sessions.create` with `"type": "memory_store"`, the right `memory_store_id` and `"access": "read_write"`.

**Are you looking at the right events?** Memory activity is visible in `agent.tool_use` events on the session stream. The path may be in either of two input fields, so test both:

```python
if event.type == "agent.tool_use":
    inp = event.input or {}
    target = inp.get("file_path") or inp.get("command", "")
    if "/mnt/memory/" in str(target):
        print(event.name, target)
```

Each printed line gives the tool's name followed by the path or command.